Counting tokens alone does not give the full price of an agent session, because session runtime is charged too. The tokens themselves also vary in price with prompt caching: cache writes are cheaper at the 5-minute duration than at the 1-hour duration. Cached-aware token charges and runtime added together make up the list cost of a session on Claude Managed Agents.